Create, describe, list, update and delete are the five verbs that end the names of the datapack tools in Meko, a shared-context plugin found in the Claude marketplace. Written in full, they are `datapack_create`, `datapack_describe`, `datapack_list`, `datapack_update` and `datapack_delete`. These sit beside Meko's separate groups of memory tools and conversation tools on the plugin's listing.